**Our gateway treats any group missing from the workspace rate limits response as uncapped. Is that safe?**

That assumption is wrong. By default, `/v1/organizations/workspaces/{workspace_id}/rate_limits` in Claude's Rate Limits API lists only overrides, which are limits set on the workspace itself. When a rate limit group doesn't appear in `data`, the workspace has no override for that group, and it inherits the organization-level limits. Absence never means unlimited.

Suppose the response has entries for two model groups but none of type `batch`. The workspace is still subject to the organization's batch limits. Have your gateway fall back to the values from `/v1/organizations/rate_limits`, or pass `include_inherited=true` on the workspace request so inherited values are returned along with the overrides.